Researching law, drafting, automating compliance and building legal AI workflows are the four activities that one Claude marketplace listing invites users to carry out with its legal data. The same listing names its intended settings as enterprise automation, compliance workflows and AI-powered legal research. These descriptions belong to Lawstronaut, a plugin that connects Claude to the Lawstronaut MCP, a Model Context Protocol server.